**Routines in Claude Tag: Recurring Work on a Schedule**

In Claude Tag, work usually begins when someone mentions @Claude in a channel. A routine removes that step for work that repeats. You tell Claude once what the work is and when to run it. From then on Claude does not wait for a mention: it runs on the schedule you gave and posts the results in the channel.

Routines suit work that should happen continuously, at times you choose, without anyone having to ask each time. A weekly report built from the team's tools is one example. A daily check that posts only when something needs attention is another. If someone on a team tags Claude with the same task every week, that task can become a routine, set up once and left to run.

Claude Tag routines come in three types:

- **Weekly or daily reports.** These include a status digest, a summary of the decisions that were made, or a list of what is blocked or waiting.
- **Continuous monitoring.** Claude watches a channel or a repository for specific changes. When it finds something, it posts an alert or a summary in the channel where the routine was set up. This lets Claude keep watch over channels and tools that no one on the team has time to check.
- **Regular checks.** Claude reviews what is pending, flags anything that is overdue or at risk, and surfaces patterns that matter.

All three types share the same mechanics. A single instruction describes the work and its timing, the schedule starts each run, and the results appear in the channel.